**"Update required" on a managed Cowork computer**

"Update required" is a message that a member may report while using Cowork (local mode) in Claude Desktop on a managed computer. It means that the computer runs a version of Claude Desktop older than the minimum required for the HIPAA configuration, the Claude Enterprise setting for organizations that handle protected health information under a Business Associate Agreement with Anthropic. Updating Claude Desktop on that computer addresses the message.